**Memory stores on self-hosted Managed Agents sandboxes**

On a self-hosted sandbox in Claude Managed Agents, a memory store's directory is a local copy and not a live mount. Memory stores are a beta feature for text documents that persist across sessions. The environment worker downloads each attached store before the agent's tools run and syncs that copy with the store. A change reaches the store, and other sessions, only at a sync. Sessions on self-hosted environments can't use memory stores on Claude Platform on AWS or on Claude Models on Google Cloud (Anthropic managed).